A school district's IT coordinator wants two departments to try Claude in Slack before everyone else does, and he needs to know which channels it will appear in.

Pairing Claude Tag (Team and Enterprise plans) covers the whole Slack workspace. After launch, people can tag Claude Tag in any channel it has joined. It joins the public channels selected at launch, if the Launch step lists any. From then on, members bring it in one channel at a time. It joins on its own only where an admin has set an auto-join channel-name rule.

Selecting two channels at launch doesn't keep it to those two, since members can add it elsewhere. For a pilot like this one, Claude Tag can be limited to specific channels, and Anthropic's Claude Tag docs explain how under "Limit Claude Tag to specific channels".